**Q: I assumed listing `/api/v1/provisioning/alert-rules` in Grafana would also tell me which rules are firing. Is that right?**

No. According to the Grafana HTTP API reference in the grafana-api skill (part of the grafana plugin in anthropics/claude-tag-plugins), those provisioning endpoints cover Grafana-managed alert rule definitions only and do not include live state. They give full create, read, update and delete access to the definitions:

- `GET /api/v1/provisioning/alert-rules` lists all rules.
- `POST /api/v1/provisioning/alert-rules` creates a rule.
- `GET /api/v1/provisioning/alert-rules/{uid}` fetches one rule.
- `PUT` and `DELETE` on `/api/v1/provisioning/alert-rules/{uid}` update or remove that rule.

For live state, use the separate read-only endpoint `GET /api/prometheus/grafana/api/v1/rules`.